**Marketplace policy at plugin install, update, refresh and autoupdate**

An administrator who limits plugin marketplaces through Claude Code managed settings needs those limits to hold whenever plugins change. Starting April 22, 2026, with version 2.1.117, Claude Code applied them when a plugin was installed, updated, refreshed or autoupdated. The two managed-settings keys that the release enforced at those four points were `strictKnownMarketplaces` and `blockedMarketplaces`.